Server-side fallback supports models from four families. The feature is a Claude Platform beta (header `server-side-fallback-2026-07-01`) that retries a refused request on another model inside the same API call. Its supported model IDs are:

- Fable: `claude-fable-5`, `claude-fable-5-1`, `claude-fable-5-2`
- Mythos: `claude-mythos-5-1`, `claude-mythos-5-2`
- Opus: `claude-opus-5`, `claude-opus-5-5`, `claude-opus-5-6`
- Sonnet: `claude-sonnet-5-5`, `claude-sonnet-5-6`